A progress update, in async tools on the Messages API, is a late result that is also a running result. Late means that it follows the call's first result, and running means that it has `status: "running"`, so the call remains open. For a test run with ID `toolu_01`, it could look like this:

```json
{ "type": "tool_result", "tool_use_id": "toolu_01", "content": "The tests are still running.", "status": "running" }
```

Claude Opus 4.8 and newer models support async tools.